# Planning note: where to run Claude Opus 5.6 when Legacy ZDR doesn't cover it

Legacy ZDR is any zero data retention (ZDR) arrangement other than Enterprise Frontier Safeguards ZDR. Some organizations on Legacy ZDR can use Claude Opus 5.6 under it and some can't, and approval or accepted terms may be needed first. The first planning step is to check coverage before any traffic moves. The options below apply when the answer is no.

**Option 1: switch the model ID and change nothing else.** This fails. On the Claude API, a Claude Opus 5.6 request that doesn't meet the 30-day data retention requirement returns a 400 error.

**Option 2: route through a cloud platform instead.** The requirement applies there too, and retention might need to be turned on. Claude Models on Google Cloud (Google managed) returns a 403 error until data sharing is on, unless the project is approved to use the model with ZDR. On Amazon Bedrock, retention that the account already turned on for another model can also apply to Claude Opus 5.6. The Bedrock retention rules, including who can use the model in AWS GovCloud (US), should be read before switching.

**Option 3: enable 30-day retention on a workspace shared by all workloads.** Calls to Claude Opus 5.6 can be made from that workspace, but the setting reaches every workload in it, including any that need Legacy ZDR.

**Option 4: split the workspaces.** One workspace has 30-day retention enabled and makes the `claude-opus-5-6` calls. Workloads that need Legacy ZDR live in another workspace, on a model with no retention requirement. This layout satisfies both constraints.